Late in a busy month, an application on Claude Platform on AWS starts receiving HTTP 429, and its retry loop never recovers. If spending for the calendar month is the cause, access returns at 00:00 UTC on the first day of the next month, or earlier if the organization moves to a higher usage tier, which it can request. The threshold it hit is the monthly spend cap that the Start, Build, and Scale tiers each carry.